Aiko maintains a documentation site and currently runs a diff after each Claude Code session to find out which `.mdx` pages were touched. She would rather see each file named as it changes.

A Claude Code mod can act after a tool has run. Its `tool.call` hook awaits `next(e)`, which covers the permission check and the tool, then does its work and returns what `next` gave it:

```javascript
on('tool.call', { tool: ['Edit', 'Write'] }, async ($, e, next) => {
  const result = await next(e)
  const changed = !result.deny && !result.isError
  if (changed && e.file_path.endsWith('.mdx')) $.ui.log('Claude changed ' + e.file_path)
  return result
})
```

A refused or failed call has `deny` or `isError` set on the result, so those calls aren't logged, and neither are other file types. Because the hook returns the result as received, Claude reads exactly what the tool returned.